Hana is building an internal review screen in Go. It should show a table of the requests for a higher Claude spending cap in her organization, and open one in detail when a manager clicks a row.

Both views map to spend limit increase requests in the Anthropic Go SDK. The table uses `client.Organization.SpendLimits.IncreaseRequests.List`, which takes `anthropic.OrganizationSpendLimitIncreaseRequestListParams`, sends GET `/v1/organizations/spend_limit_increase_requests` and returns a `*pagination.PageCursor[anthropic.SpendLimitIncreaseRequest]`. The detail view uses `Get`, which needs only a context and the request's ID, with no params struct. It sends GET `/v1/organizations/spend_limit_increase_requests/{spend_limit_increase_request_id}` and returns a single `*anthropic.SpendLimitIncreaseRequest`.

```go
// query is an anthropic.OrganizationSpendLimitIncreaseRequestListParams
page, err := client.Organization.SpendLimits.IncreaseRequests.List(ctx, query)

req, err := client.Organization.SpendLimits.IncreaseRequests.Get(ctx, spendLimitIncreaseRequestID)
```